**Code review: the stakeholder analysis call**

Under review is the Python parallelization example from the Claude Cookbook notebook "Basic workflows" (December 19, 2024), which is a conceptual sample and not production code. Here `llm_call` is the notebook's helper for one LLM request, and `stakeholders` is a list of four strings for Customers, Employees, Investors and Suppliers.

```python
def parallel(prompt: str, inputs: list[str], n_workers: int = 3) -> list[str]:
    with ThreadPoolExecutor(max_workers=n_workers) as executor:
        futures = [executor.submit(llm_call, f"{prompt}\nInput: {x}") for x in inputs]
        return [f.result() for f in futures]

impact_results = parallel(
    """Analyze how market changes will impact this stakeholder group.
    Provide specific impacts and recommended actions.
    Format with clear sections and priorities.""",
    stakeholders,
)

for result in impact_results:
    print(result)
    print("+" * 80)
```

**Arguments.** The call supplies two things: one shared prompt string and a list of input strings. Its return value is a list of strings, assigned to `impact_results`.

**Worker count.** Nothing is passed for `n_workers`, so the default of 3 becomes `max_workers` for the `ThreadPoolExecutor`. Four inputs therefore share three worker threads, and the fourth request waits for a free one. A reader who assumes that all four requests start together has misread the call. Adding `n_workers=4` would give the pool one worker per input.

**Ordering.** Futures are created in input order and their results are collected in that same order. The list thus holds one analysis per group in the sequence Customers, Employees, Investors, Suppliers, whichever request finishes first. Index 2 is the Investors analysis.

**Output.** The closing loop prints each analysis and follows it with `"+" * 80`, a row of 80 plus signs. That divider is the only thing joining the results. No step merges or synthesizes the four analyses, so a caller expecting one combined report will receive four separate texts.